**`organization_installation_preference` and inheritance**

On a plugin object in the Claude Enterprise Plugins API, `organization_installation_preference` reports the organization-wide installation value, which governs access to an organization-owned plugin. It resolves in this order:

1. The plugin's own organization-wide setting, if there is one.
2. The default of its marketplace, the container it lives in.
3. `not_available`, which hides the plugin.

While the value comes from the marketplace default, the object shows `organization_installation_preference_inherited: true`. Setting an organization-wide value ends the inheritance, and removing that setting brings the marketplace default back.